**Personal claude.ai connectors versus BigQuery access in Claude Tag**

Members of an organization may have personal connectors in claude.ai, but those are a different thing from the connection Claude uses when it queries BigQuery from a Claude Tag channel. Those channel queries travel as calls to BigQuery's HTTP API, authenticated with Claude's own service-account key. The piece that makes the calls is the Claude Tag BigQuery connector, which stands apart from members' personal claude.ai connectors.